**If someone reshuffles the spreadsheet columns, I assume Adam Ward's Claude Code digest needs its column letters updated by hand each time?**

No, his team moved away from fixed column letters. Anthropic's field events sheet had its columns rearranged three times in six weeks, so they changed the prompt for the weekly sales digest to open every run by reading the sheet's header row and verifying the column map, meaning which column holds which field, before composing anything. A hard-coded instruction such as "look at Column C" was replaced with something like "Look at the column with the event URL." Ward classed the rearranged columns as a data problem, part of the difficulty of maintaining a single source of truth.